`tool_type`, found inside `tool_info` on Inference hooks tool call frames (Claude Enterprise only), holds the versioned type of a tool that Anthropic defines, for example `web_search_20250305`. All platform tools, meaning those the Claude API runs, have it, and so do some client tools. Rules should compare the full string and avoid extracting a name or date from it. Its neighbor `toolset_name`, present on some tools, labels the server or tool group a tool belongs to but is not a stable identifier.